# Annotated listing: a Claude client that prints each status

The listing configures a client in the Anthropic Rust SDK (in beta; minor releases before 1.0 can include breaking changes). The notes follow the lettered comments.

```rust
tracing_subscriber::fmt::init(); // A

let log = middleware::from_fn(async |request, next| { // B
    let response = next.run(request).await?; // C
    println!("{}", response.status());
    Ok(response) // D
});

let client = ClientBuilder::from_env()
    .middleware(log) // E
    .timeout(Duration::from_mins(1)) // F
    .build()?;
```

**A.** The SDK logs through the `tracing` crate, and this line adds a subscriber to receive those logs. It is half of the setup: launch the program with `RUST_LOG=anthropic=debug` as well to see each request and response.

**B.** Middleware is your own code that runs around each request. `middleware::from_fn()` builds it from an async closure that takes the request and `next`.

**C.** `next.run(request)` passes the request onward and yields the response, whose HTTP status is printed on the following line.

**D.** The closure finishes by handing the response back.

**E.** Setting the middleware on the builder applies it to the requests this client makes. If only one call's status interests you, middleware is unnecessary: `client.messages().create(params).with_response().await?` returns a value with `status()`, `headers()` and `into_body()`.

**F.** The default limit is 10 minutes per request, and this line lowers it to one minute for all requests from the client. A single call can set its own limit with `client.messages().create(params).timeout(Duration::from_secs(20)).await?`.